Every month, 500 verifications are free, according to the Claude marketplace listing for a plugin that verifies identities, screens for fraud and monitors transactions in natural language. That listing also claims coverage of 14,000+ document types and 48+ languages across 220+ countries. The plugin making these claims about its free allowance and its reach is Didit.